**Q: If I turn on encryption for the MCP Inspector's secrets file, is that basically as good as the system keychain?**

No. The file store in MCP Inspector v2 is there for machines that have no OS keychain, and it offers weaker protection than one. Treat secrets kept in it as a moderate risk, and that rating applies even after you encrypt the file.

A high-entropy key covers the case where the file leaks by itself. It does nothing against root, against code running as your own user, or against someone who can read the key. If you can't accept that exposure, use a keychain or the memory store (`MCP_INSPECTOR_SECRET_STORE=memory`).